A QA engineer on Windows with Git Bash has turned off Claude's ability to run PowerShell commands by setting `CLAUDE_CODE_USE_POWERSHELL_TOOL=0`. He still has one small automation written in PowerShell that he wants to attach to Claude Code as a command hook, and he assumes that he must rewrite it first.

No rewrite is needed. He adds this field to that individual command hook:

```json
"shell": "powershell"
```

Claude Code then runs that hook in PowerShell. Hooks spawn PowerShell directly, so the field works whatever value `CLAUDE_CODE_USE_POWERSHELL_TOOL` has. This sets it apart from `"defaultShell": "powershell"` in `settings.json` and from `shell: powershell` in skill frontmatter, both of which require the PowerShell tool to be enabled.